Server-authored files landing on the host machine, followed by instructions telling the model to run them with host-side tools, is a path that an ordinary remote tool call does not open. An Agent Skill fetched from a Model Context Protocol (MCP) server does open it. Because of these extra host-side surfaces, a host is obliged to regard MCP-served skills as riskier than calling a remote tool. That MUST requirement appears in the security rules of the MCP Skills Extension, SEP-2640, a Final proposal created on 2026-04-23.